**Second question to a cached Claude research bot: what the token counts show**

A user asks a research bot another question, and the app shifts its fourth cache breakpoint to that new final message while changing nothing else. Tools, instructions, knowledge base documents and the earlier conversation come from Claude's prompt cache. The assistant's last turn and the fresh question are newly cached, and hardly any tokens follow the final `cache_control` marker. The Messages API usage lists these amounts as `cache_read_input_tokens`, `cache_creation_input_tokens` and a near-0 `input_tokens`, respectively.